**Removal rules for `server_tool_use`, `mcp_tool_use` and `connector_text`**

`server_tool_use` and `mcp_tool_use` blocks are tool calls in a Claude turn, and they share one rule when the turn is unfinished and will be continued with a new `user` message: delete the block if it has no result and isn't skipped. `connector_text` has a different test. Delete it when neither a tool call nor a `fallback` block comes after it. Both rules are preparation steps in Resumable Messages, a Claude Platform beta, for turns with no usable resumption token.